**Scheduled tasks in Claude**

A scheduled task is a saved prompt that Claude runs on a schedule: hourly, daily, weekly, on weekdays or on demand. It has access to everything that a regular task does, including connected tools, skills and installed plugins. One limit applies: it can reach files on the user's computer only while the Claude desktop app is open. Typical uses are daily reports, weekly digests and recurring data pulls.